**Code for replacing old screenshots in batches**

Leaving the message list alone until enough screenshots have accumulated keeps a computer use agent's prefix stable for prompt caching. The function below applies that rule: nothing changes while the image count is at most `keep_n + interval`, and beyond it a group of older `image` blocks becomes `{"type": "text", "text": "[Image omitted]"}`. This is `prune_old_screenshots`, an example from Anthropic's "Best practices for computer and browser use with Claude" (May 13, 2026).

```python
def prune_old_screenshots(messages, keep_n=3, interval=25):
    image_positions = [
        (msg_idx, block_idx)
        for msg_idx, msg in enumerate(messages)
        for block_idx, block in enumerate(msg.get("content", []))
        if isinstance(block, dict) and block.get("type") == "image"
    ]
    if len(image_positions) <= keep_n + interval:
        return messages

    to_prune = image_positions[:-keep_n][-interval:]
    for msg_idx, block_idx in to_prune:
        messages[msg_idx]["content"][block_idx] = {
            "type": "text",
            "text": "[Image omitted]",
        }
    return messages
```